A training coordinator, Dmitri, finds that an interactive quiz Claude built for him outlived the chat it came from, while a Research report vanished along with its chat. He asks his admin which behavior is correct.

Both are. In the new unified Claude experience (Chat and Cowork unified, on Enterprise plans), artifacts such as his quiz, including those Claude creates in conversations, don't follow the conversation's retention period. Under custom data retention, they follow the organization's periods for private and shared artifacts, or its period for all data.

Two exceptions apply. These periods don't delete artifacts published with a public link, so a quiz Dmitri published that way stays when they end. Some artifacts, such as Research reports and artifacts in some older conversations, are deleted with their conversation instead, which explains the missing report.